**Post-incident review: a progress bar that shortened our agent's runs**

*Setup.* Our test-repair agent calls `claude-opus-4-8` through the Claude API with a task budget, the beta feature (header `task-budgets-2026-03-13`) that gives the model an advisory token allowance for a full agentic loop.

*What we wanted.* Product asked for a "budget left" bar. No such number comes back from the API. The countdown is a marker that the server injects into the conversation for the model only, and it updates with thinking, tool calls, output and tool results. Neither the response nor its `usage` object reports it, and the SDK has no accessor.

*What we built.* We kept our own counter, subtracted from it after every request, and wrote the result into the optional `remaining` field of `output_config.task_budget`. Our client also resent the full conversation history on each follow-up.

*What went wrong.* Runs ended sooner than the budget allowed. The countdown reflects tokens that the model processed in the current loop, not tokens resent between requests. Lowering `remaining` while resending everything handed `claude-opus-4-8` an under-reported budget, so its countdown fell faster than it should have.

*Changes.*

1. We stopped decrementing `remaining` on these follow-ups. Left out, it defaults to `total`. Its purpose is to carry over the remainder from a prior request, such as passing our own figure forward across a compaction.
2. The bar now shows "tokens used", which we get by summing token usage across the loop's requests. Its label notes that this figure can differ from the budget that the model tracks.
3. We set a generous `total` and let the model pace itself against the server-side countdown instead of mirroring it in the client.